**A dedicated `cache_control` breakpoint for RAG documents (Claude, Python SDK)**

A dedicated `cache_control` breakpoint on RAG (retrieval-augmented generation) documents caches them independently in the Claude Messages API. The documents occupy a `system` text block that follows the cached instructions block. Updating the knowledge base then leaves the tools cache and the instructions cache valid, while the conversation segment after the documents is invalidated. On models with preserved thinking, a mid-conversation edit can cause a 400 error when thinking blocks are sent back, so the update should go in a new message.

```python
system = [
    {
        "type": "text",
        "text": "You are a helpful research assistant...",
        "cache_control": {"type": "ephemeral"},
    },
    {
        "type": "text",
        "text": "# Knowledge Base Context...",
        "cache_control": {"type": "ephemeral"},
    },
]
```